An airline crew-rostering agent asks the developer's backend for a pilot's availability and pauses for the answer. During the pause, dispatch announces a new rest-period rule, and the developer wants the agent to have it before continuing.

In Claude Managed Agents (beta), this pause is a session that is idle with the stop reason `requires_action`. System-level context is added with a `system.message` event on a supported model, but in this state the event must trail a tool result event in the same request. Build one `events` list in this order:

1. The tool result event with the pilot's availability.
2. The `system.message` event with the rest-period rule.

Sent alone, the `system.message` is rejected until the pending tool events are resolved. A session with async tools has a second option in this state: it can accept a `user.message` with a `system.message` after it.